Rob Fauber, President and Chief Executive Officer of Moody's, said: "As AI becomes the interface for decisions, trust becomes the standard." He went on to claim that Moody's decision-grade connected intelligence is key to unlocking AI for high-stakes credit and compliance decision-making. Anthropic quotes him in its guide "Claude for the financial industry."